**Running the test suite in the background**

Yusuf, a QA engineer, keeps a spare terminal tab open just to let `pytest` run. He already uses Claude Code for background work and wants the test run launched the same way, with no Claude conversation attached to it.

The Claude Code CLI flag `--exec` runs a shell command as a background job instead of starting a Claude session. The job is PTY-backed, meaning it runs with a pseudo-terminal. To launch it from the shell, Yusuf pairs `--exec` with `--bg`, the flag that starts work in the background and returns immediately:

```bash
claude --bg --exec 'pytest -x'
```

The quoted text is a shell command, not a prompt for Claude. Because `--bg` can't be combined with `-p` or `--print`, he leaves those flags out of the line.